**`--setting-sources`, `settingSources`, and the sandbox**

The `--setting-sources` flag in Claude Code and the `settingSources` option in the Agent SDK can exclude a settings source from a session. An excluded source contributes nothing of three kinds to the sandbox: its `filesystem` entries, its `Edit` permission rules, and its `Read` deny rules all stop applying there. Without an exclusion or a lock, Claude Code merges these into the sandbox's path lists.